**Q: I've been reading through the action-creator skill in Anthropic's email-agent demo. Am I right that in its invoice example the agent digs up the details from email itself before offering a button?**

Yes. The skill, part of the anthropics/claude-agent-sdk-demos repository, gives a made-up example flow that opens with the user saying "I need to follow up on the ACME invoice". The email agent first searches the user's emails and finds that Invoice #2024-001 is 15 days overdue. It then creates an action instance, meaning an action template filled in with specific parameters. The button label describes the operation: "Send payment reminder to ACME Corp for Invoice #2024-001". After the user clicks it, the action executes, sends the email and returns the confirmation "Payment reminder sent to ACME Corp".